# Sorting unlabeled secrets by prefix for Compliance API use

A secrets store often holds several Anthropic keys under vague names. The prefix tells you whether a key is a candidate for the Compliance API, the set of endpoints under `/v1/compliance/*`.

| Prefix | Key type | Works on `/v1/compliance/*`? | Created by | Created in |
| --- | --- | --- | --- | --- |
| `sk-ant-api03-...` | Claude API key | No | Not applicable here | Not applicable here |
| `sk-ant-api01-...` | Compliance Access Key | Yes | Primary owner or an organization owner | claude.ai |
| `sk-ant-admin01-...` | Admin API key | Yes, for the Activity Feed, under the condition below | Organization admin (Console Admin API key) | Claude Console |

The first two prefixes differ by one digit, so read them closely. A key starting with `sk-ant-api03-` authenticates requests to Claude models on the Claude API and is not accepted by the Compliance API.

For a Console Admin API key, the prefix doesn't settle everything. Reading the Activity Feed, the record of organization activity, depends on the `read:compliance_activities` scope. The key carries that scope only if the Compliance API was enabled for the organization at the moment the admin created it. Two keys that both start with `sk-ant-admin01-` can therefore differ: the one created while the Compliance API was off is missing the scope.

This table doesn't apply on two platforms. On Claude Platform on AWS and on Claude Models on Google Cloud (Anthropic managed), a caller presents that platform's credentials in place of a key.